**Q: In Jotform's Survey Builder for Claude, my understanding is that I can look up a form, preview it without altering anything, and still need a different step for the live link. Have I got that straight?**

You have. Jotform's Survey Builder plugin for Claude divides these jobs three ways. To browse or find survey forms, use `find-surveys`. After selecting one, `show-survey` previews that single survey without making changes to it. The live link comes from `share-survey` rather than `show-survey`, so the preview step is not the place to get it. A user who wants to locate a survey, check it and send it out would go from `find-surveys` to `show-survey` and then to `share-survey`.